Claude understands data and config files in three formats that Anthropic's Claude product overview page names: YAML (.yaml, .yml), XML (.xml) and TOML (.toml). Notebooks have their own entry on that page, which covers Jupyter notebooks (.ipynb). Both categories belong to the list of file types that Anthropic says Claude can understand.